**The count of unposted findings in Claude Code Review**

The review body is the summary that Claude Code Review posts on a GitHub pull request alongside its inline comments. When a later review that started on its own, such as after a push, leaves findings out because of its narrower focus, the review body contains a sentence counting them. A pull request author can look for that sentence to learn whether Claude found issues that it did not post.